**Letting the API discard thinking blocks after compaction**

Turns kept after a threshold compaction summary (a Claude API beta feature) can contain thinking blocks tied to history that is no longer there. Rather than filtering them in application code, a developer can have the API drop them. This takes the beta header `thinking-binding-controls-2026-08-01` plus the value `"drop_block"` for `prefix_mismatch_behavior` in the thinking block binding settings. C# and Go spell the setting `PrefixMismatchBehavior`, while Java and PHP use `prefixMismatchBehavior`. Adaptive thinking is required for it on Claude Haiku 5.5 and Claude Sonnet 5.5.